**Is the new model better, cheaper or faster for my tasks?**

Running the same typical tasks on two agents answers that question in Claude Managed Agents (beta). One is the agent as it exists today. The other has the candidate model along with the drafted prompts, the chosen model settings and the chosen advisor (a second model the agent consults). Set their results, cost and latency side by side, and update the original only afterward. That second agent is a copy of the first, made for the trial.